One screen in a knitting-pattern app, the sweater resizer, needs its duration measured. The app already logs all Claude traffic, and the Python developer wonders whether a one-off stopwatch would surround the logger or sit inside it.

It sits inside. The Anthropic SDK lets you add middleware (code that runs before a request and after its response) for a single request:

```python
client = Anthropic(middleware=[logging_middleware])

message = client.with_middleware(timing_middleware).messages.create(
    model="claude-opus-5-6",
    max_tokens=1024,
    messages=[{"role": "user", "content": "Resize this sweater pattern."}],
)
```

Every SDK other than C# places the added middleware after the client's middleware, which then wraps it. The run goes logging "before", timing "before", timing "after", logging "after". C# differs: there you supply a whole new handler list for the request, and that list sets the order. In Python, `with_middleware()` returns a copy sharing the client's HTTP client, so don't close the copy.